**Q: My habit with an unfamiliar .NET library is a throwaway `dotnet run` that dumps every member by reflection. Worth doing for Anthropic's C# SDK?**

Skip it. The first compile of such a probe is slow enough that many environments push it into the background, leaving you polling for a result. For the Claude API C# SDK, the quicker route is to find candidate names with `strings ~/.nuget/packages/anthropic/*/lib/*/Anthropic.dll | grep -i <term>`, write `Program.cs` using those names, and compile.

If you guessed a member wrong, the compiler points at it within a few seconds:

```text
error CS1061: 'X' does not contain a definition for 'Y'
```

That message names the type (`X`) and the missing member (`Y`), which gets you to the fix faster than a reflection probe would.